**Checking tool calls that are already approved in the TypeScript Agent SDK**

Some tool calls run with no permission prompt: an allow rule in settings or an entry in `allowedTools` may cover them, or the permission mode may accept them, as `acceptEdits` does with file edits. Logic placed in the `canUseTool` permission callback never inspects these calls, because the TypeScript Agent SDK doesn't invoke it for them. To check them anyway, put the logic in a `PreToolUse` hook.